Screen sharing in a Zoom meeting is reported through two webhook events, one at each end of the share. The webhooks reference in the partner-built Zoom plugin for Claude (GitHub repository anthropics/knowledge-work-plugins) gives the descriptions "Screen share started" and "Screen share ended". The event names that match them are `meeting.sharing_started` and `meeting.sharing_ended`, in that order.